**Q: New to this. What exactly is a "skill" for Claude, physically? A plugin, a file?**

A Claude skill is a document, often written in markdown, that holds instructions, constraints and domain knowledge. It lives in a designated directory, and Claude reaches it with simple file-reading tools. That is how Anthropic defines it in its November 12, 2025 article "Improving frontend design through Skills". The point of the arrangement is timing. Instead of loading everything upfront, Claude can read in the information it needs at runtime, so its context grows progressively as the task requires. A frontend design skill, for instance, would be a document of design guidance kept in that directory.